Marisol builds a tutoring agent on Claude Managed Agents through Amazon Bedrock. Months ago she created a place for the agent to keep notes about each course and labelled it "test1". The notes are now in real use, and she wants a sensible label and a short explanation without rebuilding anything.

What she has is a memory store, and she can edit it in place with the beta Update a Memory Store endpoint on Amazon Bedrock:

```
POST /anthropic/v1/memory_stores/{memory_store_id}
```

The request body takes three parameters, all optional: `name`, `description` and `metadata`. Marisol sends only the two she cares about:

```json
{
  "name": "Course Notes",
  "description": "What the tutor remembers about each course."
}
```

The store must not be archived, because an update to an archived store fails with HTTP status 400.